**Getting the agent's reply piece by piece on Amazon Bedrock**

*We're building a chat view on top of Managed Agents on Bedrock, and we want that typing effect where the reply grows as it's written. Which option gives us the text fragments?*

Request `agent.message` previews when you open the thread stream in the Managed Agents beta:

```
GET /anthropic/v1/sessions/{session_id}/threads/{thread_id}/stream?event_deltas[]=agent.message
```

With `agent.message` in the `event_deltas[]` query parameter, the connection receives `content_delta` fragments of the agent's message while that message is being produced. Append them to your view as they arrive. These deltas are best-effort, so when the final `agent.message` event is produced, replace the preview with its content, which is complete.